A project running a Zoom SDK release older than the previous major version gets no support, and upgrading is the recommended course. On the previous major, only security fixes arrive, while full support is reserved for the newest release. These tiers are Zoom's version support policy as reported by the SDK Upgrade Guide, which the partner-built Zoom plugin for Claude includes in the anthropics/knowledge-work-plugins repository for Meeting SDK and Video SDK upgrades.